Braintrust, the AI-powered recruiting platform that uses Claude, ran talent screens that were 100% AI-powered, according to Anthropic's case study of the company. The screens returned results in minutes rather than weeks and removed the cap on throughput. As of the case study, AI-powered talent screening had saved over $150K.